A cost-sensitive application on Claude Opus 4.8 that must use fewer tokens, and can accept less intelligence in return, fits the `medium` value of the effort parameter. When the job is brief and tightly scoped, or when latency matters and intelligence is not a sensitive factor, the matching value is `low`, which is best kept for those cases. Effort is the control that exchanges capability for speed and lower cost.